**Must Claude go silent until the background job finishes?**

My assumption about async tools on the Messages API: once a tool call is marked `status: "running"`, `claude-sonnet-5-6` is obliged to call `wait`, so my user hears nothing. Correct?

**Answer:** No. The wait tool is for moments when Claude has nothing else to do or say. If it has something to say while a call runs, such as a progress report or an answer to the user's question, it can say it and end its turn without calling any tool. The work is still alive at that point, so your loop must not exit on `end_turn` while a call is running. When the job finishes, send its result in a new `user` message. Async tools require Claude Opus 4.8 or a newer model.